**Reviewing a teammate's PR titled "reduce Claude API spend." It tightens budgets and moves half the work to a second model. Only dollar savings are listed. Approve?**

Not yet. Budgets, effort, model choice and multi-model architectures are tradeoff levers on the Claude API: they save money by giving up some capability, so each carries a quality cost. Ask your teammate to measure that cost against your eval and show it beside the savings. Whoever owns the product's quality bar should then accept the trade explicitly before it ships. Accuracy should never be exchanged for cost silently. Judge the result by cost per completed task, too: a cheaper setup that fails still bills its tokens, then the retry, then whatever the failure costs downstream.